# Decision Guide: What the `/deadlines` Skill Does with a Due Date

In the legal-clinic plugin of Anthropic's claude-for-legal repository, the `deadlines` skill never calculates a due date for a law school clinic. Its instructions leave computation to the student and supervisor and give Claude only a rough plausibility check, the "sanity band", meant to catch gross errors in the student's own math. The outcome depends on the following questions.

**Has the student supplied a concrete date?** If the student enters `[VERIFY]` because the calculation is unfinished, the entry is saved as `due: [VERIFY]` and the band does not run.

**Does a band file exist for the clinic's jurisdiction?** If not, the skill halts at cold-start and tells the supervisor that it can track deadlines but cannot sanity-check them. Falling back to California's table for a non-California clinic is ruled out. Once the supervisor acknowledges the gap and continues, each entry is marked `warnings: no-plausibility-band`, and its date should be reviewed as unchecked.

**Is a band known for this deadline type?** For an unusual filing or non-standard deadline with no band, the check is skipped. The entry is written, and its `warnings:` field notes that no plausibility band applies.

**Does the date fall within the triggering-event date plus the typical range?** If so, the entry is written and nothing is said. If it misses by a material margin, the skill pauses before writing and asks for a re-check against the cited rule and the computation-of-time rule. A confirmed explanation, such as tolling, waiver, a local rule exception or an atypical triggering event, lets the date stand.

**Does the matter involve another state, a specific court's local rules or a federal vs. state forum question?** The skill assumes the jurisdiction set in the clinic's CLAUDE.md, so the student should confirm the deadline against the governing rule with the supervisor before relying on it.